**What is the beta request class called in C#?**

The object that holds a whole beta request is named differently from the pieces placed inside it. In version 13.1.0 of the Anthropic C# package, messages and blocks for the beta Claude API carry a prefix, which gives `BetaUserMessageParam`, `BetaMessage`, `BetaToolUseBlock` and all of the block param types. The parameter classes around them have no prefix, even though they live in `Anthropic.Models.Beta.Messages`. For creating a message the class is plain `MessageCreateParams`, and for counting tokens it is `MessageCountTokensParams`.

```csharp
using Anthropic.Models.Beta.Messages;
// MessageCreateParams, MessageCountTokensParams: no prefix
// BetaUserMessageParam, BetaMessage, BetaToolUseBlock: prefixed
```